The allowlist pattern for `mcp_toolset` in Claude Managed Agents exposes only selected tools from an MCP (Model Context Protocol) server. It has two parts. `default_config` sets `enabled` to `false`, and `configs` turns each wanted tool on. An entry's `name` is the bare tool name exactly as the server reports it; the placeholder below stands for one such name.

```json
{
  "type": "mcp_toolset",
  "mcp_server_name": "linear",
  "default_config": { "enabled": false },
  "configs": [
    { "name": "<tool name reported by the server>", "enabled": true }
  ]
}
```